`chat:write:admin` is the Zoom classic OAuth scope, labeled "Manage Chat Message Info", that covers shared space management and custom emojis. Its shared space APIs create, delete and update settings, add or remove members, promote or demote administrators, and transfer ownership. In the Zoom plugin's reference in Anthropic's knowledge-work-plugins repository, four APIs found under `chat:write` are absent from it: Delete a chat file, Move shared space channels, List pinned history messages of channel, and Perform operations on the message of channel.